`anthropic_beta_tunnel`, the MCP tunnel resource of the Anthropic Terraform provider, exposes four read-only string attributes. One is `domain`, the tunnel's hostname. The other three are `id`, a unique identifier prefixed with `tnl_`; `created_at`, an RFC 3339 datetime string for when the tunnel was created; and `archived_at`, an RFC 3339 datetime string for when it was archived, which is null if the tunnel is not archived.